**We'll reach Claude through a cloud provider from Java. Can the provider integration sit on whatever version is newest while the core SDK stays pinned?**

Keep the two versions matched. In the Anthropic Java SDK, cloud platform integrations ship as add-ons, meaning separate artifacts outside the core `anthropic-java` library, and each platform has its own. An add-on is installed alongside `anthropic-java`, which provides `AnthropicOkHttpClient`, and both must use the same version.

In practice, your Gradle or Maven build lists two dependencies. If the core line is `implementation("com.anthropic:anthropic-java:3.27.0")`, the add-on for your platform is declared at 3.27.0 as well. Upgrade them together when you move to a new release. The SDK's platform integrations documentation lists the artifact name for each cloud platform.